# A daily cost query, argument by argument

The Python SDK call below asks the Usage and Cost Analytics API for two weeks of per-member spend in a Claude Enterprise organization. It is the input for spotting members whose usage is changing quickly. The Admin API key needs the `read:analytics` scope.

```python
import anthropic

client = anthropic.Anthropic()

cost_rows = client.beta.organization.analytics.cost.list(
    starting_at="2026-06-09T00:00:00Z",
    ending_at="2026-06-23T00:00:00Z",
    time_bucket_width="1d",
    actor_types=["user_actor"],
    group_by=["actor"],
    limit=1000,
)

for cost_row in cost_rows:
    actor = cost_row.group.actor
    if actor is not None and actor.type == "user_actor":
        print(f"{actor.user_id} {cost_row.starting_at}: {cost_row.cost.amount}")
```

**`starting_at` and `ending_at`** bound the trailing 2 weeks. The newest figures are provisional: cost for recent days can still change, and the final day might be partial. Moving both dates 1 day earlier drops that day from a week-over-week comparison while keeping the window the same length.

**`time_bucket_width="1d"`** splits spend by day. Combined with `group_by=["actor"]` and `actor_types=["user_actor"]`, it produces one row for each member on each day that the member had usage.

**`limit=1000`** is an explicit page size. This API, like the Spend Limits API, paginates with an opaque cursor, which is a position marker that the caller doesn't interpret. A member's series is complete only once every page has been read.

**The `if` line** protects the attribute access. It confirms that the row has an actor and that the actor's type is `user_actor` before the loop touches `actor.user_id` and `cost_row.cost.amount`.

**The printed amount** is a decimal string in minor units, such as cents. The Spend Limits API writes money the same way, so a value of `"2500"` in cents means $25.00 on either API.